Output format decides how a Zoom meeting bot should record. Raw PCM audio and YUV video that the bot owns come from raw capture. When a project wants MP4, M4A or transcript files hosted by Zoom, the recommended route is cloud recording managed by Zoom. The Meeting SDK Bot (Linux) guide, in the partner-built Zoom plugin of the anthropics/knowledge-work-plugins repository, gives this advice under the heading "Cloud Recording Alternative".